**Comparing the Tool Groups in the Hive Plugin for Claude**

Hive is a Claude marketplace plugin (claude.com/marketplace/plugins/hive) for managing projects, tasks, approvals, resources and customer work in Hive. Its listing gives tools, the named operations the plugin offers to Claude, in one alphabetical list with no descriptions. The table sorts listed tools by the subject that their names point to.

| Group | Tool names |
|---|---|
| Account | `accountActivityFeed`, `accountManagementStatus` |
| Project | `addProjectBudget`, `addProjectOwner`, `addStatusToProjectView` |
| Finance | `activateFinanceRetainerAgreement`, `activateFinanceSourceConnection`, `addFinanceRecordNote`, `addExpenseLine`, `addJournalLine`, `addPurchaseOrderLine`, `addWorksheetLine`, `adjustWorksheetLine` |
| Campaign columns | `addCampaignCrmColumn`, `addCampaignDeckColumn`, `addCampaignResearchColumn` |
| Comments and reactions | `addCreatorComment`, `addPostReaction`, `addPostCommentReaction` |
| Other | `addActionActualTime`, `addDashboardTab`, `addFilesToFileLibrary`, `activateSequenceVersion`, `aggregateRecords` |

With eight tools, finance is the largest of these groups. Four of the eight begin with "add" and end in "Line," covering expense, journal, purchase order and worksheet lines. Worksheet lines also have `adjustWorksheetLine`, the only name in the table that starts with "adjust."

The project, campaign column and comment-and-reaction groups hold three tools each. The campaign tools differ only in column type: CRM, deck or research. The two reaction tools differ in their target, with one naming a post and the other a post comment.

Most names in the table start with "add." Three start with "activate," and two of those belong to the finance group.